About 45 minutes and four versions separated the first request to Claude from a document ready for a product lead's review. The starting material was a Slack thread of more than 15 messages, opened during a feature launch by a sales rep who wanted non-technical collateral on how the feature works for customers and prospects. Anthropic's August 2026 account credits the work to product marketer Hema Thanki, who did it by tagging Claude in the thread with Claude Tag.